Kenji is writing validation code for a Model Context Protocol (MCP) client. When a server asks his client to run a prompt through an LLM, he needs to know which fields must be present and which he should treat as extras.

The request is `sampling/createMessage`, and its parameters have the type `CreateMessageRequestParams`. In the 2026-07-28 specification exactly two fields are required: `messages`, an array of `SamplingMessage`, and `maxTokens`, a number. Everything else is optional: `modelPreferences`, `systemPrompt`, `includeContext`, `temperature` (a number), `stopSequences` (an array of strings), `metadata`, `tools` and `toolChoice`.

Params holding only the required fields look like this:

```json
{
  "messages": [
    { "role": "user", "content": { "type": "text", "text": "What is the capital of France?" } }
  ],
  "maxTokens": 100
}
```

Sampling, including this parameter type, is deprecated as of 2026-07-28 (SEP-2577) and remains in the specification for at least twelve months.